`usage.fallback_credit.status.type` is the path to test on a retry response when you want to confirm a fallback credit. Fallback credit is the Claude Messages API beta that discounts retrying a refused request on another model when the retry sends the refusal's token. A value of `redeemed` means the credit applied. With the Python SDK, where `response` is the retry's result:

```python
credit = response.usage.fallback_credit
if credit and credit.status.type == "redeemed":
    print("credit applied")
```